# Code review: frontmatter for a PDF skill in the Agent Skills format

A contributor submitted this `SKILL.md` frontmatter for a skill stored in a directory named `pdf-processing`:

```markdown
---
name: PDF-Processing
description: Helps with PDFs.
author: example-org
version: 1.0
---
```

**`name` must change.** Uppercase letters are not allowed, so `PDF-Processing` is invalid. Use `pdf-processing`. Avoid `pdf--processing` and `-pdf` when editing, because doubled hyphens and leading hyphens are invalid too.

**`description` is too vague.** "Helps with PDFs." names no operations and no trigger. A strong version reads: "Extracts text and tables from PDF files, fills PDF forms, and merges multiple PDFs. Use when working with PDF documents or when the user mentions PDFs, forms, or document extraction." It states both the function and the occasion for using the skill.

**`author` and `version` belong under `metadata`.** The format does not define these two as fields, and the optional `metadata` field is where clients can store such additional properties. It maps string keys to string values, so write the version as the quoted string `"1.0"`. For any keys you add, choose reasonably unique names to avoid accidental conflicts.

**Consider adding `license`.** This optional field states the license applied to the skill. Keep it short, using a license name such as `Apache-2.0` or the name of a bundled file, as in `license: Proprietary. LICENSE.txt has complete terms`.

A revised version with a compact description looks like this:

```markdown
---
name: pdf-processing
description: Extract PDF text, fill forms, merge files. Use when handling PDFs.
license: Apache-2.0
metadata:
  author: example-org
  version: "1.0"
---
```